**User profile setup: three variables set by the cloud platform**

User profile setup for Claude has three variables when requests go through a cloud platform, and the platform sets all three. The first is the organization that holds the profiles, which attribute requests to end customers. The second is whatever has to be linked to that organization in advance, such as AWS accounts or Google Cloud projects. The third is the part of the request that carries the profile's ID. Amazon Bedrock, for example, takes the ID in the request body.